**Worked example: finishing a pull request on Claude Code 2.1.152**

On May 27, 2026, a developer ended a long session on the newly released Claude Code 2.1.152 and prepared a branch for merge.

She began with a search for bugs:

```text
/code-review high
```

The command had carried this name since 2.1.147 (May 21, 2026), when `/simplify` was renamed `/code-review` and its former cleanup-and-fix behavior was removed. It reported correctness bugs, and `high` was the effort level she chose. Had she wanted the findings on GitHub, adding `--comment` would have posted them as inline PR comments.

She preferred to have the findings applied locally:

```text
/code-review --fix
```

In 2.1.152 this applied the findings to her working tree once the review finished, and it surfaced suggestions on reuse, simplification and efficiency. Typing `/simplify` that day would have done the same thing, because 2.1.152 made `/simplify` invoke `/code-review --fix`. One day later, 2.1.154 (May 28, 2026) separated them: `/simplify` ran a cleanup-only review and applied those fixes instead of the full bug-hunting review.

Next she ran `/usage` to see what the session's work had drawn on. Since 2.1.149 (May 22, 2026) it split limits usage into skills, subagents, plugins and per-MCP-server cost.

One problem remained from the morning, before the context had been compacted. She filed it with `/feedback`, which from 2.1.149 onward included the pre-compaction conversation in its reports, so the exchange in question went along with the report.